The prefix `file:` marks the authorization actions that apply to the Files API on a self-hosted Claude Managed Agents server, where that API is in preview. Two examples are `file:get` and `file:attach`. These names matter to deployments that run their own authorization service, because that service needs rules for the actions under this prefix. The two examples aren't presented as the complete set, so the rules have to cover the `file:` actions as a group.